**Whose seat tier changed: reading the Compliance API feed**

A change to an organization member's seat tier shows up in the Claude Compliance API activity feed with the member named by both a tagged ID and an email address. The ID sits in `user_id`. The address sits in `user_email` and reflects the moment the tier was changed. Entries of this kind have the type `claude_user_seat_tier_updated` and can be listed with a type filter:

```
GET /v1/compliance/activities?activity_types[]=claude_user_seat_tier_updated
```